The `low` effort level on Claude Fable 5 held its own against a two-model design in Anthropic's DeepWideSearch measurements. Effort is the per-request Claude Platform control that exchanges cost for intelligence. The design it was compared with was an orchestrator, a model that hands subtasks to another model, here a Claude Sonnet 5 worker. Across 3 runs per configuration, Fable 5 at `low` matched that setup and cost 29% less. DeepWideSearch poses 220 questions in 15 domains, and every question combines many-row collection with multi-hop retrieval.